**Q: Our dependency scanner blocks bad packages in CI, so a blocked version from a bot's update can't ever execute through PR Steward, right?**

That isn't safe to assume. To reproduce a failing check on a bot's pull request, PR Steward checks out the pull request's branch and can run the repository's installs, builds, and tests. The updated dependency's code then runs wherever PR Steward runs.

A failed check from a dependency scanner, or from another tool that blocks packages, can itself start PR Steward. As a result, PR Steward might install a version that your CI refused. Weigh this before listing a bot such as `renovate[bot]` in `.claude/skills/steward/SKILL.md`, and check what a PR Steward session can reach.